**How to Supply Configuration to Claude Code from Outside the Session**

Several Claude Code 1.0 releases added flags, environment variables and SDK options that set things up before any prompt is typed. File names below are placeholders.

**1. Load settings from a JSON file.** The `--settings` flag, added in 1.0.61, does this.

```bash
claude --settings my-settings.json
```

**2. Load more than one MCP config file.** Version 1.0.73 added support for listing several files after `--mcp-config`. That release also let users press Esc to cancel an MCP OAuth authentication flow.

```bash
claude --mcp-config file1.json file2.json
```

**3. Override the system prompt in print mode.** Print mode is the one selected with `--print` or `-p`. Version 1.0.55 added the `--system-prompt-file` option for overriding the system prompt there.

**4. Set environment variables.** Two came with 1.0.61. `CLAUDE_CODE_AUTO_CONNECT_IDE=false` disables IDE auto-connection. `CLAUDE_CODE_SHELL_PREFIX` wraps the shell commands that Claude Code runs, both those from Claude and those provided by the user.

**5. Use SDK options when driving Claude Code from a program.** In 1.0.59 the Claude Code SDK gained the `canUseTool` callback for tool confirmation and the ability to specify env for the spawned process. Session support and permission denial tracking came in 1.0.77. Version 1.0.82 brought request cancellation and an `additionalDirectories` option to search custom paths.

As for input, Claude Code added support for reading PDFs in 1.0.58.